A cost calculator that hardcodes 10% of base input for cached tokens overstates the bill on eight Claude models. Claude Opus 5.6, Opus 5.5, Sonnet 5.6 and Sonnet 5.5 charge half of that, 5%. Claude Fable 5.2, Mythos 5.2, Fable 5.1 and Mythos 5.1 charge a quarter of it, 2.5%. The 10% figure holds only for the remaining models. On Claude Sonnet 5.6, for instance, 5% of the $2 base input price is $0.10 per million tokens. The line item that varies this way is the prompt caching read price.